**`e.source` in a Claude Code `settings.read` hook**

`e.source` is a string on the event that a Claude Code mod's `settings.read` hook receives. It names the single settings source a mod asked for. After the call below, `e.source` is `policy`, and `e.layers`, the array of `{ source, settings }` objects (Claude Code v2.1.304 or later), contains that layer alone. The field is absent whenever the merged settings are being read, whether the reader is Claude Code or a mod.

```javascript
$.settings.read({ source: 'policy' })
```